**Allowing, requiring or blocking tool calls in a Claude API request**

A request that provides tools can treat them in four ways. To block calls entirely, use the type `none`. To require one specific tool, use `tool` with its name. To require a call while accepting whichever provided tool is picked, use `any`. To leave the decision to Claude, use `auto`, which is also the default. Requiring a call depends on model support: Claude Haiku 5.5 accepts it and Claude Sonnet 5.6 doesn't. All four types are set in `tool_choice`.

```json
{ "tool_choice": { "type": "none" } }
```